**Q: My understanding is that the SearchAtlas Toolkit plugin has a skill holding the ground rules for the whole toolkit, meant for more than just SEO tasks. Have I got that right?**

You have. The skill is called using-searchatlas, and it contains the foundational routing rules, golden rules and parameter reference for the SearchAtlas Toolkit, a plugin on the Claude marketplace. According to the skill's own description, it should be used whenever the user works on tasks such as SEO, Google Business Profile (GBP), PPC / Google Ads or content generation. So a request about Google Ads campaigns or about generating content falls within its stated scope just as an SEO request does.